At a small travel agency, the person who sets up software for the team has been asked to get email delivery data flowing into Claude for a colleague. He is unsure which account the colleague needs and which username and password to type at the sign-in step.

For the Validity Engage plugin in the Claude marketplace, two details settle this. First, the plugin requires an authenticated Validity account, meaning the colleague must hold an account and be signed in to it. Second, users sign in with their Litmus login. The name on the credentials therefore differs from the name on the plugin, and he should tell the colleague to have the Litmus login ready when connecting. The plugin then gives read-only access to Inbox placement, Deliverability and Competitor Intelligence & Inspiration data.